Staff at an escape-room venue steer a Claude-powered hint giver by inserting instructions during play, such as "The team has found the brass key." A tidy-up routine later merges these notes and moves them to the top of the history, and earlier reasoning stops being used.

The routine is the problem. Under preserved thinking on the Claude API, a prefix check confirms that the conversation before each replayed `thinking` block is unchanged. Mid-conversation `role: "system"` messages pass it when they stay in their original position and are replayed verbatim. The same applies to turn-scoped messages that have been cleared.

Remove the routine and resend each message exactly as first sent:

```json
{"role": "system", "content": "The team has found the brass key."}
```

When an instruction becomes outdated, append a new message instead of rewording the old one.